A law-office archiving tool is refused when it tries to fetch conversation history, and the developer has no login to the settings where its credential was made. He still needs to tell an owner what to fix.

The Compliance API's error body gives him the answer. A call beyond the key's scopes returns a 403 of type `permission_error`:

```json
{
  "error": {
    "type": "permission_error",
    "message": "Missing required scopes. Got: ['read:compliance_activities'] Needed one of: ['read:compliance_user_data', 'read:org_audit']"
  }
}
```

`Got` lists the scopes the key carries, here only Activity Feed access. `Needed one of` lists the scopes the endpoint accepts. On delete endpoints the second label reads `Needed: [...]`, so any parser should handle both forms.

Compliance Access Key scopes cannot be edited after creation. The owner creates a new key that includes `read:compliance_user_data`, then deletes the old one.